A minor bug in experimental code still supports the argument that the code should sit behind explicit enablement instead of being reachable by default. How severe each bug is therefore matters little when the goal is to gate default-reachable, unused code, and vulnerabilities found along the way are only a byproduct of the work. Anthropic's Claude Security plugin takes this position in stage 1 of its attack-surface-analysis skill, Default Attack Surface Reduction.